**Q: We run Claude for Excel on Amazon Bedrock. Connector traffic gets proxied through Anthropic's servers, correct?**

It doesn't. When the Claude Office add-ins (Excel, PowerPoint, Word, Outlook) run on a third-party platform, meaning Amazon Bedrock, Google Cloud Vertex AI, Microsoft Foundry, or an LLM gateway, connectors are the remote MCP servers that you list in the `mcp_servers` configuration key or in the Enterprise Admin Console. The add-in calls each of those servers directly from the user's machine, and no Anthropic service sits in between. The practical consequence for whoever operates the MCP server is that it has to accept requests from a browser.